The Meta VR plugin in the Claude marketplace includes a component called Metavr, which runs on the user's computer. Alongside Metavr, the plugin contains agent skills for Meta VR and Horizon OS development. Among them are `hz-android-2d-porting`, `hz-api-upgrade`, `hz-immersive-designer`, `hz-iwsdk-webxr`, `hz-metavrx-layout-sdk` and `hz-metavrx-ui-set`, each of which addresses a different kind of development task.